**My client's case just took a bad turn and I'm dreading the update. Can the legal-clinic `status` skill work out how much I should tell her?**

It won't make that call. The `status` skill in Anthropic's legal-clinic plugin, from the claude-for-legal repository, states that it does not decide what to tell the client, especially where bad news or weaknesses in the case are involved. It describes an order for that situation: you and your supervising professor talk it through first, and then you have the conversation with the client. The skill's reasoning is that "Status updates are status, not strategic advice." Its client mode covers what has happened, what comes next, what the client needs to do and how to reach the clinic.